Writers using a screenplay-editing app often send several notes in a row while the agent is busy. The designer wants a grey tick for "waiting in line" and a green tick for "the agent has handled this", and the current build guesses with a two-second delay.

Claude Managed Agents exposes the real state through `processed_at` on session stream events. For a `user.message`, the field is `null` while the event is queued behind earlier ones and becomes an ISO 8601 timestamp once the agent processes it. In the TypeScript SDK:

```ts
const stream = await client.beta.sessions.events.stream(session.id)

for await (const event of stream) {
  if (event.type === 'user.message') {
    if (event.processed_at == null) onQueued(event.id)
    else onProcessed(event.id, event.processed_at)
  }
}
```

`onQueued` and `onProcessed` are the app's own functions: the first draws the grey tick, the second the green. The same field can drive pending-to-acknowledged state for anything the client sends.